**Where the provider and hooks sit in Zoom's React Native Video SDK**

A developer searching the Zoom Video SDK for React Native for its provider and hooks will find them grouped with the native module. The React Native module map in the Zoom plugin, a partner-built Claude plugin in the anthropics/knowledge-work-plugins repository, places these five names together:

```
native/ZoomVideoSdk
ZoomVideoSdkProvider
hooks/useZoom
hooks/useSdkHandler
hooks/useSdkEventListener
```

The last four are described there as the provider/hooks modules, while `native/ZoomVideoSdk` stands as an entry of its own. The map's name for the whole group is the core wrapper.